**Why a kept session can still disappear in Claude Desktop on 3P**

A user whose sessions are being kept, such as for a legal hold, remains able to delete them by hand in Claude Desktop on third-party (3P). The sidebar is one place to do it. The **Storage** window is another: inactive chats and tasks can be deleted there, and the Git worktrees of Code sessions can be removed along with their uncommitted changes and Git-ignored files. These actions stay available after an administrator sets the retention keys (`chatSessionRetentionDays`, `taskSessionRetentionDays`, `codeSessionRetentionDays`) to `3650`, the longest period.